**Guided workflows in the Reco connector**

The Reco connector for Claude, which links Claude to a customer's Reco tenant through Reco's MCP (Model Context Protocol) server, comes with four guided workflows:

1. Resolving an identity across systems
2. Investigating recent activity
3. Running a compliance gap analysis
4. Surfacing the customer's highest-severity open issues

The connector's listing in the Claude marketplace names these four in addition to plain-language queries over live security data.